Runtime crashes have been reported by users who tried one way of reducing the size of an app built on the Zoom SDK, and applying the rules that Zoom itself provides did not prevent them. A developer who takes this route accepts the risk personally. The tooling in question is ProGuard/R8, which the Zoom plugin's SDK Size Optimization guide, in Anthropic's `knowledge-work-plugins` repository, labels as not fully supported.